# Briefing for Plugin and Mod Authors: Claude Code 2.1.323

Claude Code 2.1.323 changed how plugins are installed, validated and applied. Authors should know the following points.

**Installation is stricter about submodules.** Marketplace installs and plugin installs now fail when a git submodule isn't on the commit that its repository records.

**Output on stderr changes the reported result.** When a plugin's install command writes to stderr, both `claude plugin install` and `/plugin` show a warning where they would otherwise have shown success.

**`engine.create` must be named to change anything.** A mod can use a hook on `engine.create` to add or withhold a `$` noun. From this release, a hook that reaches `engine.create` through `*`, through a namespace or through negation only observes. Adding or withholding a `$` noun requires hooking `engine.create` by name.

**Validation enforces a single form.** The command `claude plugin validate` fails a mod whose `engine.create` hook isn't written in the one accepted form. Mods that are already installed keep loading, so a validation failure and a working installation can exist side by side.

**`tool.list` hooks reach every agent.** A `tool.list` plugin hook adds or removes tools. Those additions and removals now apply to the model and to every agent.

**Plugin files are checked for keys.** According to the same changelog entry list, claude.ai chats and Cowork tasks check a plugin file for secret keys before sending it. If the file may hold one, they ask first.

Of these changes, the submodule mismatch makes an install fail, the stderr case produces a warning, and the unaccepted hook form fails validation.